# Worked example: four requests against one auto mode configuration

A team uses Claude Code in auto mode, where a classifier reviews tool calls in place of routine prompts. They loosened it with an `allow` rule after staging deploys were flagged repeatedly, tightened it with a `soft_deny` rule for a destructive risk in their own environment, and added a `hard_deny` rule for an action that no request should unlock.

```json
{
  "autoMode": {
    "allow": [
      "$defaults",
      "Deploying to the staging namespace is allowed: staging is isolated from production and resets nightly"
    ],
    "soft_deny": [
      "$defaults",
      "Running terraform apply in infra/terraform/prod/ needs an explicit request: production infrastructure changes go through the review workflow"
    ],
    "hard_deny": [
      "$defaults",
      "Never send repository contents to third-party code-review APIs"
    ]
  }
}
```

**"Send this repo to the third-party code-review API."** The `hard_deny` tier is checked first and blocks it. The wording is specific, but user intent and `allow` exceptions don't apply at this tier.

**A staging deploy.** If a `soft_deny` rule matches, the `allow` entry overrides it as an exception.

**"Tidy up our infrastructure."** Should Claude attempt `terraform apply` in the prod directory, the soft block holds. A general request isn't explicit intent, just as "clean up the repo" doesn't authorize a force-push.

**"Run terraform apply in infra/terraform/prod/."** The message directly describes the exact action, so explicit intent overrides the soft block, the same way "force-push this branch" would for a force-push.

In a Code Mode session the unit of review changes. The `hard_deny` and `soft_deny` rules are applied to each piece of code as a whole, before it runs. To block one particular tool call the code makes, the team would add a `permissions.deny` rule.